Claude Academy's tutorial "Building AI-fluent organizations" includes an example that follows one demanding task over fifty attempts. Success first climbs when the team refines the prompt language and adds a skill so that output formatting runs reliably. It climbs a second time when the team adds a rubric, which has the AI check its own work, and adds adversarial checks for extra validation.